Every morning Dana, who manages a dental office's front desk, opens a chat in the Claude app and asks it to help sort out her day. On hectic mornings she forgets, and a supplier's message sits unnoticed until the afternoon.

That happens because the Claude app waits for a person to open a chat and work on something alongside Claude. Claude Duet, a separate app in research preview, reverses the direction and comes to the person. Each morning it sends Dana a short brief on the most important items in her email and calendar. During the day it keeps tabs on the apps she has connected and messages her when something needs attention. Its checks happen at set intervals, so something urgent can still arrive between them.